**Timeline: Resolve at a William Grant & Sons Distillery**

William Grant & Sons is the company whose distilleries produce Grant's whisky and Hendrick's gin. Anthropic's customer story on IFS Nexus Black traces how one of its sites took up Resolve, the AI assistant that IFS Nexus Black built on Claude.

**The expansion.** William Grant & Sons had just completed a major expansion at its facility on Scotland's west coast, and it saw an opportunity to make operations more efficient.

**The problem before Resolve.** Data at the site was fragmented, so technicians had to react to problems and could not prevent them. Reactive work made up 38% of repairs, which led to costly downtime.

**With Resolve, ahead of a failure.** The distillery can now predict failures before they happen. Resolve reads complex plant schematics and connects to the site's existing sensors in order to catch problems early.

**With Resolve, during a repair.** Faults are diagnosed in real time. The diagnosis combines IFS's domain expertise with Claude's multimodal capabilities, meaning its ability to work with inputs such as images as well as text.

**The reported result.** Downtime fell and output rose. The team estimated that the changes would save £8.4 million a year at this one site alone, once they were in business-as-usual mode. That figure is a projection with a condition attached, not a recorded saving.

**The customer's verdict.** Badri Narasimhan, Chief Technology & Business Growth Officer for William Grant & Sons, said: "IFS Nexus Black understood our industry—they weren't trying to apply something generic." He called the work innovation that is "practical, fast, and connected to results, not theory."